Picture a hillclimb eval where the second round scored best and the third regressed. With no winner named, the renderer that builds `report.html` from `state.json` (schema hillclimb/v2) would assume the third round won, simply because it is listed last. Setting `summary.best_variant` to the right id corrects that. The baseline is decided by position: whichever object opens the `variants` array gets that role.

```json
{
  "variants": [{ "id": "baseline" }, { "id": "v1" }, { "id": "v2" }, { "id": "v3" }],
  "summary": { "best_variant": "v2" }
}
```